A civil engineering firm's agent sometimes stalls on tricky project plans, and the developer wishes it could ask another model for a second opinion partway through a turn.

Claude Managed Agents supports this with an advisor, a roster entry in the agent's `multiagent` configuration:

```
multiagent:{type:"coordinator", agents:[{type:"advisor", model:"<model id>"}]}
```

A roster can have at most one advisor, and it can be the only entry. The primary thread consults it mid-turn for strategic guidance such as planning, getting unstuck or review before finishing. The advisor must be at least as capable as the agent's own model, or the request returns a 400.

It is not a roster agent: the coordinator can't message it, and roster agents can't consult it. Each consultation is a short-lived `anthropic.advisor` thread billed at the advisor model's rates, and a failed consultation never fails the turn.